# Annotated program: reading an Anthropic Go SDK call line by line

This Go program sends one message to Claude Opus 5.6 through the Messages API.

```go
package main

import (
	"context"
	"fmt"
	"log"

	"github.com/anthropics/anthropic-sdk-go/v2"
)

func main() {
	client := anthropic.NewClient()
	question := anthropic.NewTextBlock("What is a goroutine?")
	params := anthropic.MessageNewParams{
		Model:     anthropic.ModelClaudeOpus5_6,
		MaxTokens: 1024,
		Messages:  []anthropic.MessageParam{anthropic.NewUserMessage(question)},
	}
	message, err := client.Messages.New(context.TODO(), params)
	if err != nil {
		log.Fatal(err)
	}
	fmt.Println(message.Content)
}
```

**`anthropic.NewClient()`** creates the client. The matching line is `anthropic.Anthropic()` in Python, `new Anthropic()` in TypeScript, `new AnthropicClient()` in C#, `AnthropicOkHttpClient.fromEnv()` in Java, `Anthropic::Client.new` in Ruby, and `new Client()` from `Anthropic\Client` in PHP.

**`NewTextBlock` and `NewUserMessage`** assemble the user's turn in two stages: text goes into a block, and the block goes into a message. C# expresses the same turn as `new UserMessageParam { Content = "..." }`, and Java adds `.addUserMessage("...")` to its params builder. Python, TypeScript, PHP and Ruby accept a plain map whose `role` is `user` and whose `content` is the text.

**`client.Messages.New(context.TODO(), params)`** sends the request. It takes the `anthropic.MessageNewParams` value and returns two results, a message and an error, which is why the `if err != nil` check follows. The other six SDKs named here use a "create" verb: `client.messages.create(...)` in Python, Ruby and TypeScript (with `await`), `await client.Messages.Create(...)` in C#, `client.messages().create(...)` in Java, and `$client->messages->create(...)` in PHP.